**Q: A colleague said the Verification Portal asks whether an organization is internal or customer-facing during Enterprise Frontier Safeguards setup. We're on Claude Platform on AWS and never saw that setup prompt. Did we miss it?**

You didn't miss anything. Your colleague is describing setup on Claude Platform, where the prompts do ask. On Claude Platform on AWS, and likewise on Claude Models on Google Cloud (Anthropic managed), the portal doesn't ask how your organization is used when you finish setup for Enterprise Frontier Safeguards (EFS, in beta).

Have your Anthropic account team or Anthropic support set the organization to internal use or customer use. After that, either follow the EFS setup guide for your platform or, for an eligible internal use organization, use the data retention exemption for Covered Models (models that require data retention).